**Letting TypeScript infer the type guard**

Because the latest versions of TypeScript infer type guards, a null check written as `.filter((x) => x !== null)` is enough and is the more type safe choice. A hand-written signature on the predicate, as in `.filter((x): x is Foo => x !== null)`, is therefore ruled out. Both the reasoning and the prohibition belong to the TypeScript style rules that the Eval-Driven Agent Development workshop, in the GitHub repository anthropics/cwc-workshops, gives Claude in its CLAUDE.md file.